**Starting the next task while a pull request is still in CI**

Coming back to an earlier task and finding its pull request ready to merge, or automatically merged, is the outcome Anthropic described for a workflow announced on February 20, 2026. The developer opens the pull request on GitHub and turns to something new without waiting on it. During that time the original pull request stays under watch, and fixes are attempted for any continuous integration (CI) failures. The product doing this background monitoring is Claude Code on desktop.